A PHP developer at a bakery-ordering platform runs agents in a sandbox with restricted network access. After she gives one agent a GitHub connection for opening pull requests, no session for it will start.

The cause is a check in Claude Managed Agents (beta). With a `limited` environment, session creation fails with a 400 error when the agent declares an MCP server whose host is missing from `allowed_hosts`. The GitHub MCP server's URL is `https://api.githubcopilot.com/mcp/`, so the host to list is `api.githubcopilot.com`.

She has two fixes. One adds that host to the list, spelled `allowedHosts` in PHP and Java and `AllowedHosts` in C# and Go. The other sets `allow_mcp_servers` to `true` in the environment's networking, which turns the check off. PHP spells that flag `allowMCPServers`, Java `allowMcpServers`, C# `AllowMcpServers` and Go `AllowMCPServers`.